A vendor of help-desk software deploys its Claude integration on whichever cloud each customer uses. The developer searches for a separate Python package per provider and finds nothing to pin.

All six platform client classes of the Anthropic Python SDK ship in the base `anthropic` package and are imported with `from anthropic import ...`. What varies is the extra dependencies to install:

| Client | Install |
| --- | --- |
| `AnthropicVertex` | `pip install "anthropic[vertex]"` |
| `AnthropicBedrockMantle` | `pip install "anthropic[bedrock]"` |
| `AnthropicBedrock` | `pip install "anthropic[bedrock]"` |
| `AnthropicAWS` (beta) | `pip install "anthropic[aws]"` |
| `AnthropicGoogleCloud` (beta) | `pip install "anthropic[google_cloud]"` |
| `AnthropicFoundry` | No extras |

`AnthropicFoundry`, the client for Microsoft Foundry, is the only one without extra dependencies. For a customer on Foundry, `pip install anthropic` followed by `from anthropic import AnthropicFoundry` covers installation and import.